**How do I write a Claude Approvals policy with no gaps?**

Cover every path with root rules that omit the `if` key. The first rule of the Claude Approvals starter policy does this:

```yaml
# .claude/approvals.yml
version: 1
mode: observe
rules:
  - purpose: "A change takes two people. When Claude's review passes, one is enough and Claude approves."
    paths: ["**"]
    verdict: { claude: comments, seats: 2 }
    override:
      - { if: "claude/code_review = pass", verdict: { claude: approves, seats: 1 } }
```

`paths: ["**"]` matches every file, and the only `if` sits inside the `override`, not on the rule. Delete the `mode: observe` line to enforce it. Under enforcement, such a rule avoids uncovered files that get no requirements, failures titled like **No rule applies to "src/app.go"**, and moves between covered and uncovered paths, where Approvals doesn't run.